# Worked example: checking usage with Ask Claude in Claude for Government

Dana is a tenant administrator in Claude for Government. She opens Ask Claude, the admin portal panel for questions about the product and her deployment, while one of her organizations is open.

**First question: "Which members are near a usage limit?"** Answering takes more than settings, so Claude reads further. For the open organization it can look at members and their access, seat tiers and tier names, seats, usage, limits, credits, and **Readiness** steps.

**Second question: "What is the total usage across all my organizations?"** Because Dana administers the tenant, Claude can read usage totals across her organizations. Those totals include deactivated organizations. Claude could equally read the member, seat, or credit data of any one of her organizations, or summaries of the tenant's **Identity and access**, **Seats**, **Billing**, **Readiness**, and **Admins** pages, which include billing account names.

**Third request: "Raise that member's limit."** Claude can't do this. Ask Claude reads parts of the deployment and changes nothing.

**A variation.** Suppose the **Organization Analytics connector** setting were off and locked at the tenant level. Claude would then get no usage or credit reports for Dana's first two questions, although it could still tell that a limit had been reached. If the setting were off but left unlocked, the reports would remain readable.